**Lookup card: from task to endpoint in Claude Managed Agents memory**

Start from the job in the left column. A memory store is the container that persists across sessions, and a memory is one text document in it. All of these calls are in beta and need `anthropic-beta: agent-memory-2026-07-22`.

| Task | Operation | Request |
| --- | --- | --- |
| Make a store | CreateMemoryStore | `POST /v1/memory_stores` |
| See which stores exist | ListMemoryStores | `GET /v1/memory_stores` |
| Inspect a store | GetMemoryStore | `GET /v1/memory_stores/{memory_store_id}` |
| Change a store | UpdateMemoryStore | `POST /v1/memory_stores/{memory_store_id}` |
| Remove a store | DeleteMemoryStore | `DELETE /v1/memory_stores/{memory_store_id}` |
| Archive a store | ArchiveMemoryStore | `POST /v1/memory_stores/{memory_store_id}/archive` |
| See a store's contents | ListMemories | `GET /v1/memory_stores/{memory_store_id}/memories` |
| Add a document | CreateMemory | `POST /v1/memory_stores/{memory_store_id}/memories` |
| Read a document | GetMemory | `GET /v1/memory_stores/{memory_store_id}/memories/{memory_id}` |
| Edit, rename or move a document | UpdateMemory | `POST /v1/memory_stores/{memory_store_id}/memories/{memory_id}` |
| Remove a document | DeleteMemory | `DELETE /v1/memory_stores/{memory_store_id}/memories/{memory_id}` |

That makes six operations on stores and five on memories. Three rows need a further note.

*Listing stores.* `created_at_gte` and `created_at_lte` bound the creation time, and `include_archived` governs whether archived stores show up.

*Listing memories.* The filters here are different: `path_prefix` and `depth`. Each result is either a `Memory` or a `MemoryPrefix`, so a loop over the results cannot assume that every item is a document.

*Renaming.* None of the five memory operations is a dedicated move. UpdateMemory does the job when it is called with the memory's `mem_...` ID and a new `path`. It can equally change `content` alone, or `content` and `path` in a single request.